**`role` values in a hillclimb trace**

`role` in a trace turn is one of `system`, `user`, `assistant`, `tool_call` or `tool_result`. Traces are the verbatim conversations saved by the `/claude-api hillclimb` workflow while it evaluates a Claude-powered app. Each lives at `traces/<id>_rep<k>.json`, where `<id>` is the case and `<k>` the repetition, and is a JSON list of turns:

```
{role, content, thinking?, name?}
```

`thinking` and `name` are optional.